The file-not-found error of the Claude API's text editor tool (`str_replace_based_edit_tool`) covers any attempt by Claude to view or modify a file that doesn't exist. Your application, which runs the tool's commands in its own environment, produces this error. It replies with a `tool_result` block whose `is_error` field is `true` and whose `content` states the problem, for example:

```json
{
  "role": "user",
  "content": [
    {
      "type": "tool_result",
      "tool_use_id": "toolu_01A09q90qw90lq917835lq9",
      "content": "Error: File not found",
      "is_error": true
    }
  ]
}
```